Charges on the Google Cloud bill and the familiar Claude API request format: those are the two wishes of a Go developer building a tool that drafts real-estate listings. She has sent nothing yet and wants a starting point.

Claude Models on Google Cloud (Anthropic managed) meets both. Anthropic operates the Claude API, requests carry `model` in the body with an `anthropic-version` header, and billing runs through Google Cloud Marketplace. Its guide walks through setting up the account and then making a first request:

https://platform.claude.com/docs/en/build-with-claude/claude-models-on-google-cloud/anthropic-managed

In the Google Cloud console, the offering is the option labeled **Anthropic managed**, and it comes with a new Anthropic organization for her project. Her Go client is `googlecloud.NewClient()`, and requests go to `claude.googleapis.com`. The location is `global`; multi-region and regional endpoints belong to the other offering, Claude Models on Google Cloud (Google managed).